**If we bring our own encryption key, do we lose local session transcripts in the Compliance API? And what happens when the key is unavailable?**

You don't lose them. Organizations that use customer-managed encryption keys receive transcripts of local sessions (sessions users run on their own machines, such as Cowork and Claude Code) as usual.

Behavior changes only while the key cannot be used. During that time the messages endpoint returns 503 Service Unavailable instead of transcript content. Session metadata is still listed, so an exporter can see sessions that it can't read yet. Design for that split: a successful list call doesn't show that the key is usable, and a 503 on messages is a reason to check the key.